**Where to host a Claude plugin that you want listed**

A plugin folder that exists only on your machine can be tested in Claude Code, but it can't be listed from there. The files need to be in a repository on github.com, and by the time the listing goes live that repository has to be public. The reason is that GitHub repositories are where Anthropic's directory reads plugins from.